**Where Claude Code and Cowork session data is stored**

Claude Code (local mode) and Cowork (local mode) keep session data on each developer's computer. "Local mode" means a local session: Claude Code in the terminal, Claude Code in the Code tab of Claude Desktop, or Cowork in Claude Desktop. In a HIPAA-ready organization, the organization is responsible for securing and deleting this data. Cloud sessions differ, since they are stored on Anthropic's servers. Remote Control transcripts are kept in both places, on those servers and on the computer.